**Microsoft Foundry is one platform, so Claude's adaptive thinking covers the same models however it's hosted, right? I was planning on Claude Opus 4.7.**

No, the hosting option changes the list. Adaptive thinking, where Claude decides per request whether and how long to reason, is listed for 17 models on Microsoft Foundry (hosted on Anthropic) and seven on Microsoft Foundry (hosted on Azure), both through the Messages API.

Claude Opus 4.7 appears only on the Anthropic-hosted list. The other models missing from the Azure-hosted list are Claude Fable 5.2, 5.1 and 5, Claude Mythos 5.2, 5.1 and 5, Claude Opus 5.6 and 4.6, and Claude Sonnet 4.6. If you are on Azure hosting and want an Opus model, the listed choices are Claude Opus 5.5, Opus 5 and Opus 4.8.